**Where a declared secret is hidden, and where it is not, in the MCP Inspector**

The result of a method that succeeds in the MCP Inspector v2 CLI is printed without masking, even for a value marked secret. Failures are different: errors about `--server-card` input, and the error envelopes of subsequent failures, hide that value at any position in the URL. During an import, the entry field for a secret header or URL variable conceals what you type, and so does the preview of the URL and headers. What triggers this masking is the remote's own declaration in its Server Card or pasted `server.json`.